Lucía, a freelance developer, set up room booking tools for Claude in one project. They are missing when she opens a different project, and a collaborator who cloned the first repository doesn't have them either.

She added the MCP server, the program that provides those tools, with plain `claude mcp add`. Claude Code's default is local scope, which covers one person in one project. The `--scope` option offers two wider choices. With `--scope user`, the server is saved in `~/.claude.json` and works in all her projects:

```bash
claude mcp add --scope user rooms -- \
  uvx --from "mcp[cli]==2.4.0" mcp run /path/to/server.py
```

With `--scope project`, it is saved in `.mcp.json` in the project's root folder and shared with everyone who clones the repository. A server's scope is fixed once added, so to change it Lucía first removes the server with `claude mcp remove` and then adds it again.